**Our Claude coding assistant stops for a reviewer's approval between steps. Is there a rule of thumb for when to leave the default cache lifetime?**

Yes, and it comes from counting the gaps between consecutive requests in a conversation. On any Claude model, move from the 5-minute default prompt cache to the 1-hour duration once about 1 gap in 20 or more lasts between 5 minutes and an hour, provided few gaps exceed an hour.

Check your model before committing, though. On Claude Fable 5.2, Claude Fable 5.1, Claude Opus 5.5 and Claude Sonnet 5.5, sending small keep-alive requests that keep the 5-minute cache warm can cost less than the 1-hour duration. Where guidance names your model and matches your pause pattern, it overrides the general rule.